# Design note: how Claude Code's fullscreen rendering cuts terminal traffic

**Problem.** Some terminal emulators are limited by rendering throughput, meaning how quickly they can draw what a program sends them. The VS Code integrated terminal, tmux, and iTerm2 fall in this group. Claude Code CLI users may find that the view leaps to the top of the scroll while Claude works, or that the display flashes while tool output is streaming.

**Approach.** Fullscreen rendering makes two choices:

1. It draws on the terminal's alternate screen buffer, as `vim` and `htop` do.
2. It renders just the messages that are currently visible, not the whole conversation.

The amount of data sent to the terminal per update goes down, and the difference is most noticeable in those throughput-limited terminals.

**Results for the user.** Flicker is eliminated, memory use stays flat however long the conversation runs, and mouse support is added.

**Status.** The mode is a research preview and sits alongside the classic renderer as an alternative path. Behavior may change based on feedback.

**Exception for screen reader mode.** When screen reader mode is on, Claude Code keeps to the classic renderer. Attached background sessions are the one case that still renders fullscreen. In every other screen reader session, the `/tui fullscreen` command, which normally saves the `tui` setting and relaunches, prints an explanation instead. The session doesn't switch, and the saved `tui` setting doesn't change.